**New to connectors here. Do I need to register somewhere before using RailCore with Claude, and how do I cut the link later?**

You sign in with a RailCore account, but you don't have to set one up beforehand, because it can be created during sign-in. Anything RailCore stores for your Indian Railways travel, meaning saved trips, train watches and preferences, belongs to that account. To end Claude's access, go to railcore.tech and open Account, then Sign-in and security, then Connected apps. You can disconnect Claude there at any time.